A salesperson for a solar installer finishes five phone calls in a row and has no appetite for filling in CRM fields afterward. She also suspects that a few of her deals have stopped moving, though she isn't sure which ones.

With the HubSpot Sales plugin for Claude, she logs calls and updates HubSpot records by describing what happened. For example, she can tell Claude that a homeowner asked for a revised quote and wants to talk again next week, and that description is the input for the call log and the record update.

For her second worry, the plugin offers a pipeline overview. A pipeline is the set of deals in progress, and the plugin lets her review hers to surface stalling deals, the ones that are no longer advancing. Both workflows are skills that the plugin adds to Claude.